**Should a pinned tool carry a server prefix?**

No. If a remote Model Context Protocol server called `example-mcp` lists a tool as `echo`, the pinned entry says `echo`. The toolset already identifies its server in `mcp_server_name`. When you fix a tool list for the Messages API's MCP connector (beta, with the `mcp-client-2026-11-21` or `mcp-client-2026-09-15` header), describe every tool by three things: what the server calls it, what it does and what input it takes. Those go in `name`, `description` and `input_schema` within the `tools` array of the `mcp_toolset`.